A bootcamp instructor wants to hand students the full exchange in which Claude Code helped her untangle a recursion bug. Dragging the mouse across several screens of terminal output keeps dropping lines.

Claude Code's `/export [filename]` command exports the current conversation as plain text, and it works in two ways. Given a filename, it writes straight to that file:

```
/export recursion-lesson.txt
```

On v2.1.327 or later, it refuses a filename that already exists, so a second export for another class needs a new name. Run with no filename, it opens a dialog where she chooses between copying to the clipboard and saving to a file:

```
/export
```